The owner of a small design studio hears that colleagues elsewhere mention Claude in their Slack threads and get finished work posted back. Before promising it to his staff, he needs to know whether his subscription qualifies.

The product is Claude Tag, which brings Claude into chat tools like Slack. As of August 28, 2026, when Anthropic published "How Anthropic employees use Claude Tag," it was in public beta. It was available on Team and Enterprise plans, on Anthropic's first-party service.

That gives the owner two things to check: whether the studio is on a Team or Enterprise plan, and whether it uses Claude through Anthropic's first-party service. He should also tell his staff that the product was a public beta at that date. If the studio qualifies, setup for the workspace is at claude.ai/admin-settings/claude-tag.